# Questions scientists ask about the AI Fluency for Scientists course

**I run experiments and have never used AI. Is this Claude Academy course for me?**
Yes, if you are a working life scientist. AI Fluency for Scientists serves bench, computational and clinical researchers in the life sciences, and no AI experience is needed.

**How much time does it take?**
Plan on about 3 hours for 40 lessons. Each lesson lasts between 2 and 7 minutes, and most are exercises you perform in Claude. The course is in beta.

**Will I earn a badge?**
No. This course has no completion badge.

**What should I do before giving an AI my work?**
The course advises starting with a plan. Decide how you will collaborate with the AI and what data you feel comfortable sharing with it. The groundwork lessons leave you with an understanding of different approaches to collaboration and your own rules for sharing.

**Can I judge a new model by its public scores?**
According to the course, those scores say little about your own work, and new models arrive often. It has you set up a benchmark of your own, meaning a repeatable way to measure performance on the tasks you care about. With it you can tell in minutes whether a new model is better at your work. You also decide in advance what you will do when it is.

**Does Anthropic offer researchers API credits?**
Anthropic's AI for Science program gives researchers free API credits. A university lab that appears as a case in the course is featured through that program.